**"Organization does not exist or the requester is not authorized to access it." Which is it? And why a 404?**

The message covers both. The Compliance API's organization, role and group endpoints return 404 `not_found_error` when the ID in the path (`org_uuid`, `role_id` or `group_id`) doesn't exist or no longer belongs to a tree that your key can read. Organizations can be unlinked from the parent tree, and roles and groups can be deleted.

Only the organization message names the ID. The other two are generic: `Role not found.` and `Group not found.`

To work out what happened, look for the ID in the corresponding list endpoint, then review recent organization, role or group activities in the Activity Feed.